**Interleaved thinking and progress updates share a time slot**

Interleaved thinking and progress updates both operate between tool calls on Claude Platform. With the first, Claude thinks about each tool result before acting. With the second, Claude writes short notes that come back as text while its reasoning remains hidden. Thinking titles have different timing: they are brief status lines describing what Claude is working on, and they stream while it thinks.